**Field guide to Managed Agents webhook names**

Each webhook that Claude Managed Agents delivers identifies its event in `data.type`, written as `resource.event`. Eight resource prefixes exist, and their event sets differ.

| Prefix | `.created` | `.updated` | `.archived` | `.deleted` |
|---|---|---|---|---|
| `vault` | yes | no | yes | yes |
| `vault_credential` | yes | no | yes | yes |
| `agent` | yes | yes | yes | yes |
| `deployment` | yes | yes | yes | yes |
| `environment` | yes | yes | yes | yes |
| `memory_store` | yes | no | yes | yes |
| `session` | no | yes | no | yes |
| `deployment_run` | no | no | no | no |

Other types, such as `session.status_idled` and `deployment_run.started`, fall outside these columns.

*The `.created` column.* `memory_store.created` has two possible origins: you made the store, or an Anthropic-operated process cloned one of your stores.

*The `.updated` column.* The four types use different thresholds. `agent.updated` needs a newly published agent version, so an edit that yields no version is silent. `environment.updated` needs at least one field to differ, so a no-op update produces nothing. `session.updated` reports changed session properties such as name or configuration, and `deployment.updated` reports changed deployment properties such as an edited schedule.

*The `.archived` column.* Repeating an archive on an environment or memory store that is already archived emits no second `environment.archived` or `memory_store.archived`.

*The `.deleted` column.* Payloads are thin, holding only the event type and resource IDs, so a handler usually fetches the resource to read its state. All seven `.deleted` types break that routine: the object is gone, and the event is the final word on it. An archived environment or memory store still produces its `.deleted` event when it is deleted.